Porting a self-hosted sandbox worker for Claude Managed Agents (beta) to another language raises two checks. Does the target SDK ship the class that registers your custom tool implementations? Only Python, TypeScript and Go do. And what is the factory that supplies the tools called? Moving between Python and TypeScript it remains `tools`, but a move to Go changes it to `ToolsFunc`. The class in all three is `EnvironmentWorker`.